**Is there an API call that shows which Claude Academy courses our people are taking?**

Yes. The List Academy Enrollments endpoint of the Claude API does that: `GET /v1/organizations/academy/enrollments`. It lists the Academy Enrollments of your organization's members. An enrollment is one member's progress in one Claude Academy course, so each item in the list pairs a person with a course.

```bash
curl https://api.anthropic.com/v1/organizations/academy/enrollments \
    -H 'anthropic-version: 2026-10-21' \
    -H "Authorization: Bearer $ANTHROPIC_API_KEY"
```

The key in that request has to be an Admin API key with the `read:academy` scope. The endpoint serves Claude Enterprise organizations only. Claude Platform (Claude Console) organizations and organizations with HIPAA readiness enabled can't use it.